Whether a Claude API customer pays by card or by invoice comes down to the type of account. A solo developer building a side project on a standard account uses one of the major credit cards, which Anthropic accepts for such accounts. A large company that is an enterprise customer has more choice, since invoicing and other payment methods can be arranged for enterprise customers.